**Manual Docker Compose install of an MCP tunnel, step by step**

The manual install of MCP tunnels on Claude Platform (research preview) has six steps:

1. Copy the tunnel token and domain from the Claude Console.
2. Run `mkdir -p mcp-tunnel/{data,config}` and generate certificates with `openssl`.
3. Register the CA in the Console.
4. Write `config/mcp-proxy.yaml`.
5. Write `docker-compose.yaml` with `cloudflared` and `mcp-proxy`, optionally adding the sample MCP server.
6. Run `docker compose up -d`.

No `setup` service appears anywhere in this sequence.